`client.organization.workspaces.members.add` in the Anthropic Python SDK adds a member to a Claude Platform workspace through the Admin API. The workspace ID is the positional argument, while `user_id` and `workspace_role` are keywords. The result carries `user_id` and `workspace_role`. This example expects an `org:admin` access token in `ANTHROPIC_AUTH_TOKEN`, with `ANTHROPIC_API_KEY` unset.

```python
client = anthropic.Anthropic()

member = client.organization.workspaces.members.add(
    "wrkspc_01JwQvzr7rXLA5AGx3HKfFUJ",
    user_id="user_01WxYzAbCdEfGhJkMnPqRsTu",
    workspace_role="workspace_developer",
)

print(f"user_id: {member.user_id}")
print(f"workspace_role: {member.workspace_role}")
```